**Q: Zoom Meeting SDK: I have an `IMeetingService`. How do I reach the camera and gallery-order helpers?**

Go through the video controller. Calling `GetMeetingVideoController()` on `IMeetingService` returns an `IMeetingVideoController`, and the partner-built Zoom plugin's Windows Meeting SDK guide lists three getters on it:

- `GetMeetingCameraHelper(userid)` returns `IMeetingCameraHelper`, for Pan-Tilt-Zoom control of a remote camera.
- `GetSetVideoOrderHelper()` returns `ISetVideoOrderHelper`, for gallery video order (Windows-only).
- `GetMyCameraController()` returns `ICameraController`, for the local camera device (Windows-only).

The first getter takes a user ID, while the other two take no arguments.

```cpp
IMeetingVideoController* videoCtrl = meetingService->GetMeetingVideoController();
if (!videoCtrl) return;

unsigned int targetUserId = 12345;
IMeetingCameraHelper* cameraHelper = videoCtrl->GetMeetingCameraHelper(targetUserId);
```